A training coordinator is coaching new inspectors whose write-ups keep stopping at whoever or whatever was nearest the defect. She wants shop-floor examples of going one level deeper.

The reference on candidates and the 8D, part of the root-cause-capa skill in Anthropic's Claude for Manufacturing plugin, gives three pairs:

| Symptom | Root cause underneath it |
|---|---|
| The operator misread the print | Two revisions were in circulation and the shop copy was uncontrolled |
| The tool was worn | The tool-change interval was set for a different material |
| The gage read wrong | Calibration lapsed and nothing flagged it |

In each pair, the symptom identifies who to talk to. The root cause identifies what to change so the problem cannot happen again, and the skill tells Claude to keep pushing until it reaches that kind of answer.